**Sending a design to another app or a file**

Adobe, Base44, Canva, Gamma, Lovable, Miro, Replit, Vercel, and Wix are all among the destinations to which a design made with Claude can be sent. Anthropic lists them as connectors, its term for the links that pass work along to other apps. A user who needs a file instead can export as HTML, PowerPoint, or PDF. Both the connectors and the exports are features of Claude Design.